So far Amara, who builds internal tools for a university department, has only tried her Zoom integration while signed in as herself, with everything working. She wonders whose point of view she is missing and which failures she should provoke on purpose.

Two items in the pre-launch checklist of the Zoom plugin's testing and development guide answer her. The plugin is partner-built for Claude and published in Anthropic's knowledge-work-plugins repository, and the checklist is headed "Before Going Live". One item reads "Test with multiple user types (host, participant, admin)". The other reads "Test error scenarios (invalid tokens, network failures)".

Amara therefore runs her integration as a host, as a participant and as an admin. She then checks how it behaves when a token is invalid and when the network fails. These are two of the checklist's eight items.